**Sentry connector plus plugin: do I need both?**

*Setting up Claude Tag. Token's ready. Why is there also a Sentry plugin?*

Use both, because they do different jobs. The Claude Tag Sentry connector gives Claude a credential and access to Sentry's HTTP API. The Sentry plugin, which comes from Anthropic's plugin marketplace, is what tells Claude how to call that API. Anthropic's setup pairs the two for that reason. In practice, the connect form may offer to include the plugin, in which case you keep that box selected; if it doesn't, you add the plugin on Claude Tag's Skills and plugins tab.